Marek's bookshop is hosting an author reading on Friday. He wants to announce it on several platforms at once, but he insists on reading the wording for each one before it goes live.

The Windsor.ai for Local Business plugin in the Claude marketplace provides the command he needs:

```
/publish-post
```

This command drafts one post and publishes it to Instagram, Facebook Pages, LinkedIn Pages, Threads, TikTok, YouTube or Google Business Profile. It can also cross-post to several of them. Publishing happens after the user approves every version. If Marek chooses Instagram, his Facebook Page and his Google Business Profile for the reading, he approves each version before the announcement is published. For a smaller notice, he can use `/publish-post` to send a post to a single platform.